Every time it builds a request, a construction-estimating assistant on Claude Mythos 5.2 downloads the floor-plan image again and re-encodes it. The picture looks identical, but conversations keep losing their earlier reasoning.

The bytes have drifted. Preserved thinking on the Claude API checks each `thinking` block against the messages before it, so a re-fetched URL or re-encoded upload that comes out differently alters an earlier turn.

The Files API suits this case. The floor plan is referenced by its `file_id`, which keeps the content stable from turn to turn. One expectation needs correcting: a `file_id` does not reduce the tokens an image costs, so it does not work as a cap on image volume. If plans are too expensive to keep, the assistant downscales them at ingestion, before the first request that includes them.